**`tool_name_conflict`: what triggers it and what doesn't**

`tool_name_conflict` is raised when a `tool_definition`, the by-value payload of a `tool_addition` block, claims a name held by a different type of tool. The Claude Messages API answers with HTTP 400 and places the code in `error.details.error_code`. Version upgrades don't trigger it: a newer version of the same tool, sent under the same name, isn't treated as another type and replaces the earlier definition. The rule belongs to the inline tools beta enabled by `inline-tools-2026-09-15`.